**Moving slow commands out of the way sooner**

Lena maintains a game engine whose asset build is slow. When Claude Code runs that build, it stays in the foreground, and she would like anything lasting more than half a minute to carry on in the background.

The environment variable `CLAUDE_CODE_AUTO_BACKGROUND_TIMEOUT_MS` sets that point. It gives the number of milliseconds after which a foreground Bash or PowerShell command in the main conversation moves to the background. The move happens only if that time comes sooner than the command's own timeout. The variable is unset by default, and the minimum value is `2000`.

For thirty seconds, Lena writes this in `~/.claude/settings.json`:

```json
{
  "env": {
    "CLAUDE_CODE_AUTO_BACKGROUND_TIMEOUT_MS": "30000"
  }
}
```

Claude Code reads the file directly, so the value applies however `claude` was launched.